**Q: A colleague told me that turning on usage analytics lets admins read our Claude Desktop chats and see which files we opened. True?**

That's mistaken. The usage reports that Claude Desktop sends in a third-party (Desktop 3P) deployment never contain prompts, responses, file names or contents, tool names, tool inputs or outputs, folder or project names, connector names, or host names.

What they carry is counts and technical labels, such as sessions, tokens, estimated cost, the tab, the model identifier, the time, and the app version. Each report is tied to your Claude account, so administrators can see how much you use the app, but the reports don't show what you discussed or worked on.